**Is there a way to test my secret manager setup without booting the whole server?**

*I'd hate to discover a bad policy only when someone saves a credential.*

Use `cma-server validate-store`. On self-hosted Claude Managed Agents, this command creates a test secret under your configured prefix, reads it and deletes it, all without starting the server. On a host, it looks like this:

```bash
./cma-server validate-store -config /etc/cma-server/config.yaml
```

Success shows up in two ways: the output finishes with a line saying `pass`, and the exit code is `0`. Run the check before the server's first start, and repeat it whenever a policy changes. If your `secret_store` points at Azure Key Vault, run it against your own key vault before relying on that setup. The command belongs where the server runs, with the server's environment.